The Small Business plugin's chain-seams guide, published by Anthropic, allows a total to travel down a chain of skills as context but forbids it from entering a ratio computed by a skill that measures a narrower universe. Each rate, whether return on spend, conversion, revenue per channel or share of product, is computed against the base the channel can actually touch, and the output names both figures. Its sample wording begins: "Online revenue was USD 23,653 of the quarter's USD 971,794."